Leaving summarized messages in place after a summary, reordering old `thinking` blocks, or cutting one from the middle of the sequence are all flagged as the same kind of problem when captured Claude API requests are diffed for preserved thinking, the replay check on models such as Claude Fable 5.2. The flag is no advisory: it is a break, and it affects the exit status of the Python script `prefix_diff.py`. The script marks it with its `!` chain line, printed as `CHAIN-BREAK`.